An access token printed by `gcloud` authorizes a request that runs a deployment immediately. The POST carries `Content-Length: 0`, the version and beta headers, and a URL naming the project, the `global` location, the workspace and the deployment:

```bash
curl https://claude.googleapis.com/v1/projects/$ANTHROPIC_GOOGLE_CLOUD_PROJECT/locations/global/workspaces/$ANTHROPIC_GOOGLE_CLOUD_WORKSPACE_ID/invoke/v1/deployments/$DEPLOYMENT_ID/run \
    -X POST \
    -H 'Content-Length: 0' \
    -H 'anthropic-version: 2026-10-21' \
    -H 'anthropic-beta: managed-agents-2026-04-01' \
    -H "Authorization: Bearer $(gcloud auth application-default print-access-token)"
```

This form is how the Claude API's beta Run Deployment Now endpoint is reached on Google Cloud (Anthropic managed).